Settings > Account in Claude is where you log out a lost device. Do this if you lost the device along with the passkey for your saved logins, the website credentials Claude uses to sign in for you, because that device may still be able to use them. If the passkey is gone, you can also select "Start over," which irreversibly deletes the logins it locked. Saved logins are in beta and rolling out gradually on Pro, Max, and Ultra plans in the US.